**Q: Surely the error body explains why Anthropic refused my federated token? I've been logging the whole thing and I can't find a reason in it.**

A: The reason isn't in there. A failed Workload Identity Federation exchange can return an opaque response: HTTP `401`, error type `authentication_error`, message `Authentication failed`. Parsing it further won't tell you what was wrong.

Open the authentication history page in the Claude Console, at `platform.claude.com/keys/workload-identity?tab=history`, which shows the deny reason. If your identity provider is Okta, also check the federation issuer's `issuer_url`. A mismatch there is the most common Okta-side cause of failure, and the URL must include the `/oauth2/<auth-server-id>` path of a custom authorization server.